`.page` is the outer container class in the ledger-card layout, the panel-based design that Anthropic's Small Business plugin uses for its HTML artifacts. It is a flex column, so the bordered panels inside it stack with `gap` rather than margin. The artifact style guide also gives wide tables their own `overflow-x: auto` wrapper so that the page never scrolls sideways.

```css
.page {
  display: flex;
  flex-direction: column;
  gap: 1.25rem;
  max-width: 840px;
  margin: 0 auto;
  padding: 2rem 1.5rem;
}
```